An editor at a local news site nearly reverted a prompt edit to her Claude-powered headline generator. It scored two points below the figure in her notes, which was measured ten days earlier.

The old figure is the weak link. Identical code commonly drifts a few points between measurement days, so her edit could be fine. Eval hill-climbing (`/claude-api hillclimb`) handles this with a no-change control: a run of the app without the candidate change, scored alongside the candidate. Whenever time or an environment change separates the baseline (the original measurement of the unmodified app) from a round, the keep-or-revert decision is gated against that control and not against the stale baseline number. The editor therefore scores both versions today, with and without her edit, and compares those two results.